**Child first, parent by name: updating nested objects in Managed Agents (Ruby)**

Changing something that lives inside something else requires two IDs, and the Ruby SDK for Claude Managed Agents (beta) orders them the same way for vault credentials and for session resources. You lead with the ID of the inner object as a positional argument, then label the container's ID with a keyword. For a credential stored in a vault this gives `client.beta.vaults.credentials.update(credential.id, vault_id: vault.id, ...)`. For a repository mounted on a session it gives `client.beta.sessions.resources.update(repo_resource_id, session_id: session.id, ...)`. The new values, such as `auth:` or `authorization_token:`, take the place of the dots.